**Subagent stopped working. How do I find out why? (Claude Managed Agents)**

Read `stop_reason` on that subagent's `session.thread_status_idle` event. In Claude Managed Agents (beta), each agent in a multiagent session has its own session thread, and this event on the primary stream means the thread's agent is awaiting input. A subagent waiting on your client looks like this:

```json
{
  "type": "session.thread_status_idle",
  "id": "sevt_01ABC...",
  "session_thread_id": "sthr_01DEF...",
  "agent_name": "code-reviewer",
  "stop_reason": {
    "type": "requires_action",
    "event_ids": ["sevt_01XYZ..."]
  }
}
```

Two related events answer different questions. `session.thread_status_running` marks a thread starting activity, and `session.thread_created` gives you a new thread's `session_thread_id` and `agent_name`, which let you tell whose status you are looking at.